# Following one request: which organization does a Plugins API read return?

The Plugins API lists and downloads plugins for Claude Enterprise organizations. Where several organizations are linked under a parent, the questions below help predict what a `GET` request like this one returns.

```http
GET /v1/organizations/plugins?organization_id={organization_id}
x-api-key: {key}
anthropic-version: 2026-10-21
```

**Is `organization_id` present?** If it is left out, the response describes the organization in which the key was created. A key that has no organization of its own has nothing to fall back on and must supply the parameter every time.

**Is the value well formed?** Two formats are accepted: the UUID displayed in claude.ai's settings and its `org_`-prefixed equivalent. Anything else yields `400`.

**Can this key look beyond home?** Keys scoped `read:plugins` or `write:plugins` are confined to the organization that they were created in. A key unable to read linked organizations gets `404` when it names any organization but its own. Crossing over requires `read:org_audit` or `read:compliance_org_data` on a key created for all linked organizations, and the latter scope reads plugins only while the Compliance API is on.

**Is the target eligible?** The organization must sit under the key's parent and have the API available. Failing either test returns `404`.

**What becomes readable?** Every `GET` endpoint takes the parameter, including the one that downloads a version's files. A parent-bound key with either scope can thus retrieve members' personal plugin files from any eligible organization under the parent. The Compliance API Activity Feed might log the download, though an entry is not guaranteed.

These questions apply to reads alone, since writes do not accept `organization_id`.